**Requirements for an in-house dashboard of Claude spend by cost code**

*Purpose.* Show Claude Enterprise usage and cost for each value of the `cost_code` project tag inside our own reporting tool. A project tag is a label on a claude.ai project, set through an Admin API that is in beta.

**R1. Data feed.** The dashboard pulls usage and cost by project and by project tag into our systems, so that readers aren't limited to the totals shown in claude.ai.

**R2. Matching scope.** The spend page in claude.ai counts tags on chats and sessions in its totals. Our reports can be made to include those tags, and the dashboard does so in order to cover the same ground.

**R3. Freshness notice.** Some hours can pass between a tag change and its appearance in reports. The dashboard states this beside recent figures and raises no alert for a change that isn't visible yet.

**R4. Coverage notice.** The screen explains that a project's tags count only usage inside that project, and only in some Claude products. Readers shouldn't take the sum of the tagged rows for the organization's whole spend.

**R5. Project directory.** Tagging requests for classic projects, the kind that bundles chats, need a `claude_proj_` ID. The candidates for supplying it are a CSV export in claude.ai, the Analytics API and the Compliance API. We choose the Analytics API, so the key must be created with `read:analytics`, because scopes can't be added later.

**R6. Key handling.** An Enterprise Admin API key used on the project tag endpoints can read and set tags on private projects, which goes further than a person's access. The key stays with the back-end job and isn't passed to dashboard users.